**Q: I'm new to Zoom's Video SDK and want captions in my web app. Is there anything in Claude's plugins that covers this, and what do I need set up first?**

Yes. The Zoom plugin, a partner-built Claude plugin in the GitHub repository anthropics/knowledge-work-plugins, has a `video-sdk` skill that contains a guide to implementing live transcription in the Zoom Video SDK for Web. The file is `partner-built/zoom-plugin/skills/video-sdk/web/examples/transcription.md`.

Two prerequisites are listed in that guide. The first is at the account level: live transcription must be enabled on your Zoom account. The second concerns the session, which must have the live transcription feature available. Confirm both before you write the code that starts transcription and listens for captions.